Artifacts in Claude Enterprise are eligible under Anthropic's Business Associate Agreement (BAA) only when they are artifacts in chat. Three kinds are not covered: published artifact pages, artifacts in Cowork (local mode) and artifacts in Code (local mode). They stay outside the BAA even if the organization can access them. Eligibility assumes that the Primary Owner has activated HIPAA compliance and accepted the BAA.